**Q: I'm new to SSH. Claude Desktop rejected my server's host key and now there's a "Review new key" button. Is it safe to press?**

Yes, select **Review new key**. Claude Desktop then shows a fingerprint for the host key that the machine presented. Compare that fingerprint with the machine's own.

If the two match, select **Trust new key**. Be aware that this replaces every key saved for that host. If they don't match, select **Cancel** and don't connect, because something intercepting the connection also presents a new key. When someone else manages the machine, tell that person which fingerprint Desktop showed you.